**Decision guide: where a custom security rule belongs in Claude Code**

The security-guidance plugin for Claude Code accepts custom rules in two places: a YAML or JSON patterns file for the string match that runs on each file edit, and a Markdown guidance file for the model-backed reviews at the end of each turn and on commits Claude makes. What the rule must detect decides the location.

**The violation is recognizable text.** Put it in `.claude/security-patterns.yaml`. Entries under `patterns:` use a regex or substrings and run deterministically alongside the built-in patterns. A hardcoded key prefix is a good fit: `substrings: ["sk_live_", "AKIA"]`.

**The violation depends on logic.** Write it in `.claude/claude-security-guidance.md`, describing the threat model and review checklist in plain language:

```markdown
# Security guidance for this repo

- All routes under `/admin` must call `require_role("admin")` before any database read.
```

The reviews load this file as extra context beside the built-in vulnerability checklist. Model review suits such rules because the end-of-turn review finds what a string match cannot, such as authorization bypass, insecure direct object references, injection, server-side request forgery and weak cryptography.

**The violation must never land.** The plugin alone is not enough. Guidance rules steer the reviewer and are not deterministic guardrails: violations come back as findings for Claude to fix, writes are not blocked, and nothing guarantees that every violation is caught. Pair the plugin with a hook that blocks the edit or with a CI check.

**You want fewer findings.** Neither file helps, since both are additive and cannot disable built-in checks. A guidance line telling the reviewer to ignore a vulnerability class does not suppress those findings.